**Design note: runtime-built schemas for a Rust extraction service**

Our service lets each customer choose which fields to pull from incoming emails, so no fixed Rust type describes the result. We will build the JSON schema at runtime and send it as plain JSON through structured outputs on the Claude API, a stable feature that makes Claude's response follow the schema in the request. The model is `claude-opus-5-6`, which is among the supported models.

**Request shape.** The schema goes in `output_config.format`. With the Rust SDK, a generated schema for two fields is wrapped like this:

```rust
let format = JsonOutputFormat::new(json!({
    "type": "object",
    "properties": {
        "plan_interest": { "type": "string" },
        "demo_requested": { "type": "boolean" },
    },
    "required": ["plan_interest", "demo_requested"],
    "additionalProperties": false,
}));

let params = MessageCreateParams::builder()
    .model(Model::ClaudeOpus5_6)
    .max_tokens(1024)
    .messages([MessageParam::user(prompt)])
    .output_config(OutputConfig::new().format(format))
    .build();
```

**What constrains the generator.** Any schema it emits has to respect the structured outputs schema rules. Four topics fall under them: complexity limits, which JSON Schema features are supported, the order of properties, and how a schema is compiled. Complexity limits deserve attention here because customers control the field list. The generator must set `additionalProperties` to `false` on each object and omit unsupported features, since those produce a 400 error.

**Schema transformation.** Helpers that transform schemas for structured outputs are part of the Claude SDKs. In Rust, passing a schema through `anthropic::json_schema::transform()` before sending it moves constraints that the API does not support into field descriptions, and we will add that step. If another team ports this service to Java, PHP or Ruby, it should review the helper options available for that language.